**Oneteam and Its Claude Connector: Structure and Communication**

Oneteam is listed in the Claude marketplace, where it describes itself as "the modern Employee Experience platform to connect, train, and retain the people who represent your brand every day." Its connector is the set of tools that gives Claude native access to a user's Oneteam platform, so that the organisation can be run and analyzed through natural language. One condition applies to the whole connector: every tool operates on one organisation that the user belongs to.

**Organisations and people.** Oneteam describes an organisation's structure in terms of communities, teams and function groups. Through the connector, Claude can list the user's organisations and show that structure. It can also create communities, teams and function groups in bulk. New members are invited by email, and Claude can assign them to communities and function groups. The tools in this area include `list_my_organisations`, `get_organisation_structure`, `create_organisation_structure` and `invite_user`.

**Feed and messaging.** The connector covers both sending messages and reading the response to them. An organisation message can be published or scheduled, and it can go to everyone or to a targeted audience. Claude can read the social feed, search it, and pull the comments and replies on any post in order to analyze how people responded. The tools here include `create_organisation_message`, `get_feed_messages` and `get_message_comments`.

A user could therefore have Claude set up several teams, invite the people joining the organisation, schedule an announcement, and later examine the replies, with each tool working on one organisation of which the user is a member.